**`report_findings` and `MAX_SUBAGENT_TURNS`**

`report_findings` is the custom tool that ends a subagent in Anthropic's Python orchestration-mode example for the Claude API, where subtasks run as parallel agent loops. When it is called, the tool input is serialized as indented JSON and becomes the subagent's return value. `MAX_SUBAGENT_TURNS` caps the loop, and a subagent that exhausts the cap returns a fixed notice.

```python
for _ in range(MAX_SUBAGENT_TURNS):
    ...  # request, then for a report_findings block:
    report = json.dumps(block.input, indent=2)
    ...
    if report is not None:
        return report
return "(subagent hit the turn limit before finishing)"
```